Ten to 20 vulnerabilities per day is what a skilled security analyst can investigate thoroughly, while the customers of one cybersecurity company had millions of findings waiting. Both figures come from Damiano Bolzoni, co-founder and CTO of that company, Kai, who gave them in a claude.com case study on how Kai's platform uses Claude to investigate and triage findings autonomously.